**Which Omnicasa skill fits the request? A decision guide**

The Omnicasa plugin in the Claude marketplace brings data from Omnicasa, a real estate CRM, into Claude. It ships with three skills, and each one states the situations it is intended for. The questions below sort a request among daily-briefing, listing-texts and omnicasa-basics.

*Is the user asking about the day ahead?* When a real estate agent wants to know what's on today or tomorrow, or asks for a morning overview, daily-briefing is the match. It presents the agenda grouped by property visit and adds the tasks that are due or overdue.

*Does the request concern the wording of a property ad?* Writing a new ad text or description, rewriting an existing one, or translating one belongs to listing-texts. The languages it names are Dutch, French and English. Its texts are drawn from the property's own data, and they are saved after approval.

*Will the task read or change anything in Omnicasa?* If it involves properties, contacts, agenda, tasks, documents or messages, omnicasa-basics is meant to be used. This skill sets out the house rules for working in the CRM with the omnicasa tools.

The third question overlaps with the first two. A briefing reads the agenda and tasks, and a listing text starts from property data, so both kinds of request also meet the condition given for omnicasa-basics.